"How much can quality drop?" is skipped by `/claude-api latency-optimize` when the Claude project has no eval, meaning no evaluation that scores its answers. Quality can't be checked in that case, so the question doesn't apply. The workflow says instead: "No eval, so quality can't be checked. I'll label results 'quality not checked'." Latency results then carry that label.